**Briefing: the API Connections - Automations.app plugin**

API Connections - Automations.app is a plugin in the Claude marketplace. Its maker is Automations.app, and it appears under two categories, Data and APIs. Its developer tier is Verified, the label for plugins that come from developers whose identity Anthropic has verified.

**Scope.** According to its marketplace listing, the plugin contains 12 independent API connection skills. The listing names eleven subjects for them: secure authentication, validation, field discovery, read-only queries, pagination, sync, caching, quotas, normalization, permissions and credential lifecycle.

**Choosing an API.** One of the skills, `api-connector-selection`, addresses which API should feed a business report. It compares authorized APIs for a business reporting use case and builds a connector decision matrix, a side-by-side comparison of the candidates. The matrix covers five things:

- access
- resources
- freshness
- quotas
- data-sharing rights

**Checking a connection.** A second skill, `api-connection-validation`, addresses whether a connection works as intended. It designs an API health check that is bounded and read-only, so the check is limited in extent and does not write data. The check verifies four things:

- account identity
- approved scopes
- selected resources
- a real data response

Resources appear in both skills. In `api-connector-selection` they are a criterion for comparing APIs, and in `api-connection-validation` the selected resources are something that the health check confirms.